**Fixed decisions and moment-dependent decisions about tool calls**

If the decision about a tool call in Claude Code concerns a command or path that never changes, write a permission rule, such as `Bash(npm test)`, because a rule takes no code. When the answer changes with current state, such as which Git branch is checked out or what value another hook has recorded, code has to look at that state. For those cases a Claude Code mod registers a hook on the `tool.check` event.